Tomasz, a freelance translator on a Max plan, granted Claude in Chrome access to a client's website some time ago and now wants to change that. He can't find where those choices are kept.

Access to specific sites is managed in the extension settings. To get there:

1. Click the Claude extension icon.
2. Click the three dots in the upper right corner of the side panel.
3. Select "Extension settings."

This lands on the Permissions page. There he can review the sites that have "always allow" status, meaning ongoing permission for Claude to act without asking each time, revoke permissions for a specific website, and see his permission history. Claude in Chrome is available on all the paid plans: Pro, Max, Ultra, Team and Enterprise.